**Q: Everyone on my team types `--add-dir` for our shared library repo every single time we start Claude Code. Can that be made permanent?**

Yes. Add `"additionalDirectories"` to your team's `settings.json`, and Claude Code will always include those folders. The `--add-dir` flag and the `/add-dir` command give Claude access and permissions to additional folders when you're working across repositories, and the setting covers the case where the same folders are needed every time. Since the Claude Code team recommends checking `settings.json` into git, commit the change so your teammates receive it too. You can keep `--add-dir` or `/add-dir` for folders you need only occasionally.